A support agent at a hardware retailer keeps missing tickets that mention a specific part code. Its developer, Lindiwe, has only meaning-based search in place, and an exact string like a product ID does not reliably surface.

Keyword matching is the job of the full-text builder in the Claude Cookbook's MongoDB Atlas recipe for Claude Managed Agents. The Python function `build_lexical_pipeline` returns a `$search` stage, a `$limit` stage, and then a `$project` stage:

```python
def build_lexical_pipeline(query, *, limit, search_index=SEARCH_INDEX_NAME) -> list[dict]:
    return [
        {"$search": {"index": search_index, "text": {"query": query, "path": LEXICAL_PATHS}}},
        {"$limit": limit},
        _project_stage(),
    ]
```

Here `search_index` names the Atlas Search index, `LEXICAL_PATHS` lists the text fields to match against, and `_project_stage()` produces the projection that keeps the configured fields and drops `_id`. Lindiwe sets those for her ticket collection and calls the builder from the handler of a custom tool on her Managed Agent.